**Q: A Claude Code tool call was rejected with `source` = `"config"`. Which rule did it?**

The `claude_code.tool_decision` OpenTelemetry event can't tell you: no attribute names the rule or setting that refused a call. `"config"` means a decision made without prompting, by one of these unidentified sources:

* Project settings, personal allow or deny rules, or enterprise managed policy
* The `--allowedTools` or `--disallowedTools` flags
* The active permission mode
* The auto mode classifier, whose verdict appears in `classifier_verdict`
* A rest-of-session grant from an earlier prompt in the same interactive CLI session
* The tool being inherently safe
* On v2.1.336 or later, an Agent SDK `canUseTool` callback or `--permission-prompt-tool` tool answering with `decisionClassification: "config"`

A failed permission prompt request also reports `"config"`.